A user's prompt reaches a Claude Managed Agents (beta) agent as an event sent to a session that already exists. In Python, the event `{"type": "user.message", "content": [{"type": "text", "text": "What's the weather in Tokyo?"}]}` goes in the list passed to `client.beta.sessions.events.send(session.id, events=[...])`. The session itself must come first, at the point where Claude Agent SDK code would enter `async with ClaudeSDKClient(...)` or call `query(...)`. The replacement for those entry points is `client.beta.sessions.create(...)`, which is `POST /v1/sessions` in curl and `ant beta:sessions create` in the CLI.